An upgrade re-test of a React Native app on the Zoom Video SDK should run from start to finish across five stages: init, join, media/helper calls, leave and cleanup, in that order. A test that ends after a successful join leaves three of them unchecked, namely the media/helper calls, leave and cleanup. The partner-built Zoom plugin for Claude, in the anthropics/knowledge-work-plugins repository, calls this sequence the "full lifecycle". Re-testing it is the third item on the upgrade checklist in `version-drift.md`, the plugin's React Native Video SDK troubleshooting guide on version drift.